**How big can a plugin upload be? Ours bundles a lot of assets, and I'd like to know what happens if we go over.**

The ceiling is 200 MB for the request body. Send more than that to `POST /v1/organizations/plugins` in the Claude Enterprise Plugins API and the response is `413`. Size is separate from validity: an upload that breaks the API's upload requirements is refused with `400`. So a `413` points to the amount you're sending, while a `400` points elsewhere. Besides broken upload requirements, this endpoint also returns `400` when the target marketplace is synchronized from Git or already holds 1,000 plugins.